**Q: Salesforce is included in Anthropic's knowledge-work-plugins sales plugin, so I figured I could install it and sign in on my own. Am I missing a step?**

You are missing one, and it belongs to your admin. Salesforce and Microsoft 365 (Outlook, Teams, SharePoint) are both included connectors in the sales plugin, but your organization's admin has to enable each one in Claude before people can sign in.

Salesforce has an extra piece: enabling it includes setting up your organization's Salesforce app. Until the admin has done this, the skills can still run on material you provide, such as an uploaded pipeline export.